The default protections of the MCP tunnel architecture on Claude Platform (research preview) number three: IP validation, end-to-end encryption and outbound-only connectivity. They are strong, yet they account for only part of a deployment's security. The rest depends on how the operator configures and runs the tunnel stack, for example by requiring OAuth on MCP servers and rotating credentials.